**Troubleshooting: exceptions from the Anthropic Python SDK**

The Python SDK for the Claude API signals two kinds of failure with subclasses of `anthropic.APIError`: being unable to connect, and receiving a 4xx or 5xx error response. The class tells you where to look for detail.

**Symptom: `APIConnectionError`.** The SDK could not reach the API. Inspect the exception's `__cause__`, which holds the underlying exception.

**Symptom: `APITimeoutError`.** The request timed out. This class is a subclass of `APIConnectionError`, so a handler for `APIConnectionError` catches it too, and `__cause__` is again the place to look.

**Symptom: `APIStatusError`.** The API answered with an error response. The status is in `status_code`, and `response` is the raw `httpx2.Response`, including its headers.

**Symptom: `AttributeError` when reading `_request_id`.** The `_request_id` property identifies a request and must be read on the top-level object that a method returns. Reading it on a nested object, or on a message built from a stream, raises this error. Inside a `client.messages.stream(...)` block, use `stream.request_id`, which has no leading underscore:

```python
from anthropic import Anthropic

client = Anthropic()

with client.messages.stream(
    max_tokens=1024,
    messages=[{"role": "user", "content": "Say hello there!"}],
    model="claude-opus-5-6",
) as stream:
    print(stream.request_id)
```

**Reporting a request to Anthropic.** Include the request ID, a string such as `req_018EeWyXxfu5pfWkrYcMdjWG`. For most methods, including a non-streaming `client.messages.create()` call, it is the returned object's `_request_id`, which the SDK copies from the `request-id` response header.